A hotel-concierge chat service builds clean, append-only requests, and logs written at the end of its own code confirm it. Earlier reasoning from Claude Mythos 5.1 still gets dropped. Between the service and the Claude API sits a shared model router that another team runs.

The logs were taken too early. A router is able to rewrite the system prompt, the tools or the message history after the application has finished building the request. Preserved thinking, which Claude Mythos 5.1 has, checks each `thinking` block's `signature` against the system prompt, tools and earlier messages that the API receives, so a rewrite made in transit invalidates the block just as an edit in the app would. When traffic crosses a gateway, proxy or model router, the requests should be captured on their way out of that layer.